Estimating next sprint's work, a developer at a bakery chain pencils in two days for creating and wiring up cloud storage. The chain's recipe-scaling assistant runs on Claude Platform, and she figures that accepting Anthropic's program terms obliges the team to supply somewhere to keep data.

Whether the task belongs in the sprint depends on which feature the chain uses. On Claude Platform, a single set of terms covers Enterprise Frontier Safeguards (EFS, in beta) and Enterprise Data Controls. This chain accepted them only for Enterprise Data Controls, and in that case a company doesn't need its own storage bucket, so she can drop the item.

Adding cloud resources is the next step for companies that use EFS itself. Either way, access is granted when the **Programs** page in the Claude Console, at platform.claude.com/settings/programs, shows **Configure**.